Prompt caching's savings ceiling, as sized for a Claude API workload, begins with the would-be cached prefix: the input that is shared across requests and byte-stable from one to the next. The spend on that input is re-billed at the cache-read rate of the model the application calls. This rate is a fraction of the base input price, and the fraction differs by model, so it has to be looked up on Anthropic's Pricing page for the specific model in use.